# Comparison: the text fields of `AgentDefinition` in the TypeScript Agent SDK

`AgentDefinition` configures a programmatically defined subagent, and four of its string fields hold free text. Each one ends up somewhere different.

| Field | Required | Role |
| :- | :- | :- |
| `description` | Yes | Explains in natural language when to use the agent |
| `prompt` | Yes | Serves as the system prompt |
| `initialPrompt` | No | Becomes the first user turn, submitted automatically, when the agent is the main thread agent |
| `criticalSystemReminder_EXPERIMENTAL` | No | Adds a critical reminder to the system prompt; experimental |

```typescript
import type { AgentDefinition } from "@anthropic-ai/claude-agent-sdk";

const planner: AgentDefinition = {
  description: "Use before starting a large refactor",
  prompt: "You map dependencies and propose refactoring steps.",
  initialPrompt: "Outline the modules in this repository.",
  criticalSystemReminder_EXPERIMENTAL: "Propose steps; do not apply them.",
  permissionMode: "plan"
};
```

Standing instructions belong in `prompt`. An opening request belongs in `initialPrompt`, which is tied to running on the main thread. The reminder field joins the system prompt rather than the user turns, and its experimental status is part of its name.

Tool execution has a dedicated setting, separate from these texts. `permissionMode` takes a `PermissionMode` value (`"default"`, `"acceptEdits"`, `"bypassPermissions"`, `"plan"`, `"dontAsk"` or `"auto"`) and sets the mode for tools run within the agent. In the example, `"plan"` requests planning mode, in which Claude explores and plans. Whether an agent's own mode takes effect is decided by the subagent inheritance rules.